Finding a file and finding a company policy swap the top two positions. A policy or factual question favors the wiki or knowledge base, which holds official documentation, over cloud storage, with email and chat behind them. A hunt for a document favors cloud storage, the primary place docs are kept, over the wiki or knowledge base, followed by email, chat and the task tracker. These are weighting priorities, not exclusions, set by the source-management skill of Anthropic's Enterprise Search plugin.